# Worked Example: When Does `prune_old_screenshots` Fire?

Anthropic's May 13, 2026 best practices for computer use with Claude include this example function, which replaces old screenshots with text placeholders in batches so the prompt cache survives:

```python
def prune_old_screenshots(messages, keep_n=3, interval=25):
    """Replace older screenshots with text placeholders in batches.
    Only prunes when the total count exceeds keep_n + interval, so the
    message prefix stays byte-stable for `interval` turns between prunes."""
    image_positions = [
        (msg_idx, block_idx)
        for msg_idx, msg in enumerate(messages)
        for block_idx, block in enumerate(msg.get("content", []))
        if isinstance(block, dict) and block.get("type") == "image"
    ]
    if len(image_positions) <= keep_n + interval:
        return messages

    to_prune = image_positions[:-keep_n][-interval:]
    for msg_idx, block_idx in to_prune:
        messages[msg_idx]["content"][block_idx] = {
            "type": "text",
            "text": "[Image omitted]",
        }
    return messages
```

With Anthropic's suggested starting defaults, `keep_n` is 3 and `interval` is 25, so the threshold is 28.

- **Up to 28 images:** the function lists the position of each `image` block, finds 28 or fewer, and returns the messages untouched. Cache breakpoints keep hitting.
- **At 29 images:** the count passes the threshold. The three newest screenshots are excluded, 25 older ones become `{"type": "text", "text": "[Image omitted]"}` in one pass, and four images remain.
- **Afterward:** earlier content stays byte-identical until the count exceeds 28 again.

A larger `interval` would push the threshold higher. That yields fewer prunes and better cache efficiency, at the price of more full-resolution screenshots and more tokens. Anthropic recommends tuning against measured cache hit rate and total input tokens on a representative trajectory.

Anthropic also names a real limitation: whatever falls outside the buffer is lost, including the original instructions, prior attempts and the agent's position in the task. Tasks under about 50 actions tolerate this, while longer ones should add compaction, a summary of the conversation written before history is discarded.